**A colleague says the directory named in the `something already exists at the memory store's path` message is always junk. I'm nervous about deleting it. Who's right?**

You are right to hesitate. On a Claude Managed Agents (beta) self-hosted host, that directory may belong to a live session, so first find out whether any worker still runs a session using that path.

If one does, don't remove it. That worker deletes the directory itself once it finishes with the session.

If none does, remove the directory that the log line names. Deleting has a cost even then: any edits in it that had not synced to the memory store are lost.